**The limit of two CAs and a halted replacement**

The limit of two certificate authorities (CAs) on a Claude Enterprise MCP tunnel can halt a CA replacement, and a replacement halted there doesn't count as under way. That matters because revocation is allowed only with no replacement under way and with each install passing a tool call test on the CA that remains. Installs with a revoked or expired CA, or serving no requests, are excused from testing, yet their CAs stay on the in-use list. Research preview tunnels need release 3.0.0 or later.